A shopper asks the ACME storefront for a universal travel adapter that can charge a laptop; a good reply makes one search and shows a single product card, the 65 W adapter, asking nothing back. A reordered resistance band set should come with a note that the price has changed since the earlier purchase. An unused yoga mat past the 30 days counted from delivery gets no return opened. These expectations come from the fresh-session test prompts in the retail README of anthropics/commerce-agents.